**I keep seeing 8 MiB come up around MCP on self-hosted Claude Managed Agents. Is that the rejection threshold or the storage maximum?**

Both. On a self-hosted Claude Managed Agents server, 8 MiB plays two roles for Model Context Protocol (MCP) traffic:

- **Refusal threshold:** a response over 8 MiB is refused, and the model reads an error instead of the tool's result.
- **Storage maximum:** the server stores up to 8 MiB of an MCP tool result.

The figure isn't a promise about what the model reads, since long results are shortened and the model might read only part of one. If you want the server to store less than 8 MiB, lower `mcp.max_result_bytes` in the MCP server settings.